**Q: Setting up my laptop for Claude API work in Python. Can I keep the key out of the script completely, and if so, where does the SDK look for it?**

You can, and for local development that is the preferred setup. Construct the Anthropic Python SDK client with empty parentheses:

```python
import anthropic

client = anthropic.Anthropic()
```

With no arguments, the client resolves credentials from the environment. It can use any of three things: the `ANTHROPIC_API_KEY` environment variable, the `ANTHROPIC_AUTH_TOKEN` environment variable, or a profile created by `ant auth login`. Set up one of them and the script needs no secret in it. Don't hardcode an API key in the code.